**`/v1/messages/count_tokens` as a free first pass for preserved-thinking breaks**

`/v1/messages/count_tokens` costs nothing and samples nothing, which makes it the cheapest way to look for preserved-thinking breaks on the Claude API. A break is an edit to earlier conversation content that invalidates later `thinking` blocks on models such as Claude Fable 5.1 and Claude Haiku 5.5. Replay captured conversations against the endpoint in `error` mode, and each 400 marks a break. Run this before a paid `/v1/messages` replay. The Python probe script does it with:

```text
python3 shared/preserved-thinking-migration/drop_block_probe.py captures/ --yes --count-tokens --mode error
```